**Picking a model for an agent that adds and drops tools between turns. Which ones qualify?**

Mid-conversation tool changes, the Claude API beta that adds and removes tools while the cached prompt prefix survives, are supported on these models:

- **Opus:** Claude Opus 4.8, Claude Opus 5, Claude Opus 5.5, Claude Opus 5.6
- **Fable:** Claude Fable 5, Claude Fable 5.1, Claude Fable 5.2
- **Mythos:** Claude Mythos 5, Claude Mythos 5.1, Claude Mythos 5.2
- **Sonnet:** Claude Sonnet 5.5, Claude Sonnet 5.6
- **Haiku:** Claude Haiku 5.5

Watch the Sonnet row: Claude Sonnet 5 is excluded even though 5.5 and 5.6 are in. Requests also need a beta header, either `inline-tools-2026-09-15` or `mid-conversation-tool-changes-2026-07-01`; Bedrock Mantle and Vertex have only the second.